**"Scale impact": Step 3 of Anthropic's life sciences AI guide**

"Scale impact" is the title of Step 3 in Anthropic's Enterprise AI Transformation Guide for Life Sciences. It deals with the move from successful pilots to AI adoption across a whole organization, and it names three requirements for that move. The first is structured training that builds real capability. The second is centers of excellence whose members include scientific domain experts. The third is governance that scales along with adoption while protecting patient safety and compliance.